**Q: So my app opens fine on its own, but when I load it inside Zoom the frame gets blocked and I'm a bit lost. What is it that tells Zoom's browser it's allowed to show my page?**

Check your `Content-Security-Policy` header. Its `frame-ancestors` directive is what allows Zoom's embedded browser to load a Zoom App, and without that directive the browser blocks the frame. The Zoom Apps security guide in the partner-built Zoom plugin (`anthropics/knowledge-work-plugins`) marks this point as critical and gives the value `frame-ancestors 'self' zoom.us *.zoom.us`. In Express it is set like this:

```javascript
res.setHeader('Content-Security-Policy',
  "frame-ancestors 'self' zoom.us *.zoom.us"
);
```

CSP stands for Content Security Policy. The header belongs on all responses, and the guide's Marketplace review checklist includes it too.